**A custom worker that executes everything it is asked to**

An e-commerce team built its own worker for an inventory agent, calling the Environments Work endpoints of Claude Managed Agents (beta) directly. The worker, a process on the team's servers that claims sessions, executes every tool call it sees and writes the output to a local log. A developer reviewing it suspects two steps are wrong.

She is right on both counts. A custom self-hosted worker runs only the tool calls that the session's permission policy allows. The team's code needs to honor that policy before it executes anything, as the Python, TypeScript, and Go SDK workers do.

Output also has to go back to the session. The worker returns each result as an event, either `user.tool_result` or `user.custom_tool_result`. A local log can remain for debugging, but every tool call that the worker runs needs its result sent as one of those two events.